**Q: A rate limit error sailed straight past my `except ValueError` retry block and killed my Claude streaming loop. SDK bug?**

That's expected behavior. Around `client.messages.stream(...)` in the Anthropic Python SDK, `except ValueError` catches one thing: streamed tool JSON that the SDK could not parse at all, which can happen with eager input streaming. API errors are not `ValueError`, so they propagate and that block never retries them. Give them their own clauses:

```python
try:
    with client.messages.stream(model="claude-opus-5-6", max_tokens=64000,
                                tools=tools, messages=messages) as stream:
        for event in stream:
            pass
        response = stream.get_final_message()
except ValueError:
    ...  # unparseable tool JSON: re-issue the turn, with a bound
except anthropic.RateLimitError:
    print("\nRate limited. Please wait and retry.")
except anthropic.APIStatusError as e:
    print(f"\nAPI error: {e.status_code}")
```